`retry-after` is a Claude API response header that gives the number of seconds to wait until a request can be retried. Retrying sooner than that might fail. The header is not present on every 429 response, and the 429 returned when an organization reaches its monthly spend cap never carries it.